**Q: We already use Amazon Bedrock in AWS GovCloud (US). I assume that means anyone on our account can start using Claude Mythos 5.2?**

No. Claude Mythos 5.2 is offered through Amazon Bedrock in AWS GovCloud (US), but access is for eligible, verified U.S. public sector security teams. Anthropic set out both conditions, eligibility and verification, when it announced the model's availability there on November 30, 2026. The stated purpose is cyber defense: teams work with Claude Mythos 5.2 to find and fix vulnerabilities. A team that wants access starts by having its account owner or admin apply through Anthropic's Cyber Verification Program.